The adoption playbook in Anthropic's deployment guide for financial services has three phases, in the order foundation, pilot, and scale. For each stage it gives the actions and pro-tips that Anthropic says work at that point. When the guide was introduced on May 5, 2026, Anthropic described the playbook as something firms could run against right away.